**The three tiers of MCP server auth**

Anthropic's `build-mcp-server` skill, from the mcp-server-dev plugin, sorts authentication for MCP servers into three tiers.

Tier 1 is no auth or a static API key. The user provides the key once at setup, and the server reads it from an environment variable:

```typescript
const apiKey = process.env.UPSTREAM_API_KEY;
if (!apiKey) throw new Error("UPSTREAM_API_KEY not set");
```

This works equally for local stdio servers, remote servers and MCPB bundles, which package a local stdio server with its runtime. A developer who needs nothing more can stop at this tier.

Tier 2, the preferred one for OAuth, is OAuth 2.0 via CIMD (Client ID Metadata Document), in which the host's `client_id` is an HTTPS URL where its client metadata is published.

Tier 3 is OAuth 2.0 via Dynamic Client Registration (DCR). The MCP host discovers the server's `registration_endpoint`, POSTs its metadata there to register itself as a client, gets back a `client_id`, and then runs the auth-code flow. The server carries the same responsibilities as under CIMD, except that it runs a registration endpoint that stores client records rather than fetching the `client_id` URL. MCP spec 2025-11-25 demoted DCR to MAY, so it is a backward-compatibility fallback, worth implementing when hosts that haven't moved to CIMD must be supported.

Clients choose among these mechanisms in a priority order. Pre-registered credentials come first. CIMD is next, if the authorization server advertises `client_id_metadata_document_supported`. DCR follows, if the authorization server has a `registration_endpoint`. Prompting the user comes last.